A coworking chain's room-booking assistant reorganized some calendar exports last week, and a manager wants to know whose request caused it. The developer saw log lines scroll by in the terminal at the time but cannot find them now.

The app uses the Claude API's bash tool (`bash_20250124`) with the Python audit setup:

```python
import logging

logging.basicConfig(level=logging.INFO, format="%(asctime)s %(message)s")
```

With this configuration, records go to `stderr` by default. Keeping them requires pointing them at a file or at the team's logging pipeline.

Saved lines containing only a command and its output still wouldn't answer the manager's question. Each record should include whatever ties it to the request in the application, such as the end user and the `tool_use_id`, the identifier linking a `tool_result` to the `tool_use` block in which Claude asked for the command.